**When the report gets rebuilt**

Choosing the next edit is the last thing that happens in a hill-climbing round on a Claude-powered app, and it follows a refreshed report. That report waits in turn for the results to be confirmed on disk, which can only happen once the runner has been launched and has finished. Earliest of all, the main session of `/claude-api hillclimb` makes the edit and records it in `vN/change.*`. The file regenerated near the end, by the full or lite report builder, is `report.html`.